# Design note: storing Compliance API activities without losing meaning

This note covers a table that ingests activities from the Compliance API endpoint `GET /v1/compliance/activities`. Four activity types shape the schema.

**One row can stand for several requests.** `admin_connector_request_resolved` records an admin approving or dismissing pending member requests to enable an MCP connector. Keep the numeric `resolved_count` in its own column next to the string `mcp_server_id`. Its `decision` has three possible values, `"approved"`, `"dismissed"` and `"unspecified"`, so a boolean column is too narrow.

**Some enumerations are open.** `admin_request_resolved` records the answer to a member's request for admin action. Its optional `resolution` field says how the request was resolved: `"decision"` indicates that an admin of the organization approved or dismissed it, and `"unspecified"` or null are also possible. Records stored before the field existed omit it, and more values may be added over time. Store it as nullable text with no fixed list of allowed values.

**Access time has its own field.** `anthropic_access` records an Anthropic employee accessing customer data under a permitted access reason, given in `reason_code` as `"incident_response"`, `"safety_review"` or `"unspecified"`. The optional `accessed_at` is a date-time for when the data was accessed and may be null. Give it a nullable column separate from `created_at`.

**Retired types still arrive.** `age_verified`, meaning a user's age was verified, is retired, and the feed no longer records age verifications. Activities of that type recorded earlier are still returned, so a historical backfill can encounter them. Keep the type in the parser, and do not alert on the absence of new ones.